`DISABLE_UPDATES` is an environment variable introduced in Claude Code 2.1.118 (April 23, 2026). It completely blocked all update paths, and that included a manual run of `claude update`. It was stricter than `DISABLE_AUTOUPDATER`, so the two variables are not interchangeable when every route to a new version has to be closed.